Session transcripts in Anthropic's Compliance API carry three kinds of conversation data for both local sessions (on users' machines) and remote sessions (in the cloud). User prompts are returned as `text` blocks, assistant responses are included as text output only, and tool calls appear along with their results. For a local session, the transcript reflects what Claude was asked to do and what it returned. It is not a record of what occurred on the device.